**How to bring up an MCP Tunnel with Docker Compose**

MCP Tunnels, in private beta, connects Claude to MCP servers in a private network without opening inbound ports. You run two components: cloudflared, which is Cloudflare's tunnel agent, and the Anthropic-provided MCP Gateway. These steps start in an `mcp-gateway/` directory whose `docker-compose.yaml` defines the `setup`, `cloudflared` and `mcp-gateway` services.

**1. Provision.** Paste your API token at the hidden prompt and run setup.

```shell
read -rs API_TOKEN && export API_TOKEN
docker compose run --rm setup
sudo cat tunnel-data/tunnel-domain
```

Setup creates the tunnel through the Tunnels API, generates a CA and a server certificate, registers the CA with Anthropic and writes everything to `./tunnel-data/`. The last command prints your tunnel domain. Revoke the API token before you continue.

**2. Configure.** Write `config/mcp-gateway.yaml` with your own domain and servers. Because `tunnel_domain` is set, each route key is a subdomain prefix.

```yaml
listen_addr: ":8080"
log_level: info
shutdown_timeout: 30s
tunnel_domain: abcd1234.tunnel.anthropic.com
tls:
  cert_file: /data/tls.crt
  key_file: /data/tls.key
routes:
  docs: http://docs-mcp.internal:8080
upstream:
  allowed_ips:
    - 10.0.0.0/8
```

Then point cloudflared at the gateway in `config/cloudflared-config.yaml`:

```yaml
ingress:
  - service: http://mcp-gateway:8080
```

**3. Start.**

```shell
export TUNNEL_TOKEN=$(sudo cat tunnel-data/tunnel-token)
docker compose up -d
docker compose logs -f
```

To run on several VMs, copy `mcp-gateway/` to each host, since one tunnel token and one set of certificates serve every replica. Consider moving the CA private key (`ca.key`) and the tunnel token from `tunnel-data/` to secure storage.

**4. Register.** In claude.ai, an organization admin opens Organization Settings → Connectors → Add → Custom → Web and enters the tunnel hostname, here `docs.abcd1234.tunnel.anthropic.com`. The `docs` prefix matches the route key. Each user then opens Settings → Connectors and clicks Connect for every server they want to use.